The Skill Creation Process is the procedure defined by the skill-development skill, part of the plugin-dev plugin in the GitHub repository anthropics/claude-plugins-official. It guides the building of skills, which are modular packages of knowledge, workflows and tools for Claude. Its steps are meant to be followed in order, and a step is skipped only when there is a clear reason it does not apply. The first four steps are understanding the skill with concrete examples, planning the reusable skill contents, creating the skill structure, and editing the skill.